**What do AI agents and Claude actually do at the top level of the maturity model in Anthropic's code modernization playbook?**

The top level of the playbook's example maturity model is called Optimized. As Anthropic describes it, AI agents at this level scan systems proactively and produce modernization proposals that include return-on-investment (ROI) analysis. Claude's part in that description is to read legacy code, understand its intent and automatically create cloud-native microservices with full test coverage. This is Anthropic's characterization of what an organization at the fourth and highest level of the example model looks like, above Ad hoc, Planned and Systematic.